A colleague who wants to try the customer linking flow of a just-created Linked billing (beta) app must be added to a list first. The app isn't live yet, since new OAuth apps in the Claude Console start out in testing, and until publication nobody outside that list is able to link. The list is called **Test users**.